`ResultError`, which the Python Agent SDK (`claude-agent-sdk`, version 0.2.140 or later) raises when a run ends with an error result message, is a subclass of `ProcessError`, the exception for a failed Claude Code process. Because of that inheritance, an `except ProcessError` block that is already in your code catches `ResultError` too, with no change needed.

```python
async def main():
    try:
        async for message in query(prompt="Fix the failing build"):
            print(message)
    except ProcessError as e:  # also catches ResultError
        print("Claude Code process failed:", e)
```